# The "Introduction to Claude Tag" course on Claude Academy

Claude Academy offers a course named "Introduction to Claude Tag". It moves from a first tag to ongoing work that Claude owns, and it closes with one course quiz of 15 minutes, followed by a completion badge.

The opening part is called "Get started with Claude Tag". Its first lesson has the learner tag Claude to see what can be done. The next three lessons each take one place where Claude can be used: a DM (direct message), a public channel and a private channel. A lesson on picking the right place for the work finishes this part.

After that, the course turns to shaping how Claude works in a team's channels. One method it teaches is refinement: Claude's work in Claude Tag can be refined through memory and instructions.

The later lessons deal with the size of the job. "Run one task well" teaches how to write a request Claude can work with. The course then widens the scope by expanding Claude's ownership to larger tasks and ongoing work, in a lesson titled "Expand what Claude owns". "Review your team's habits" is the last lesson before the quiz.

The quiz appears under the heading "Check your understanding" and is labelled quiz 1 of 1, so a learner has no other quiz to take in this course.